**Subpoenas, warrants and Anthropic user data**

A subpoena or a warrant, provided that it was validly issued, is the kind of instrument a government can use to seek information about Anthropic's customers or end users. Both are examples of what Anthropic's policy on governmental requests calls valid legal process. Without such process Anthropic does not disclose, unless it believes there is an emergency risking imminent physical harm or death that prompt disclosure may avert.